**Which beta types keep a plain name in the Claude C# SDK**

A developer writing beta Claude API calls in C# might expect every beta type name to begin with `Beta`. That expectation fails in version 13.1.0 of the Anthropic package. The parameters for creating a message are called `MessageCreateParams`, and those for counting tokens are called `MessageCountTokensParams`. `Speed`, `Display` and `Effort` are also unprefixed, as are helper unions including `Tool` and `ContentBlock`. All of these live under plain names inside `Anthropic.Models.Beta.Messages`, so the imported namespace is what selects the beta versions.

```csharp
using Anthropic.Models.Beta.Messages;
// MessageCreateParams, MessageCountTokensParams, Speed, Display and Effort
// now refer to the beta types
```